When a post goes live, a team may want likes, comments and reposts from teammates' profiles to be scheduled for it. Claude can arrange those three kinds of action, known as team engagement, through the Ordinal connector in the Claude marketplace. Two tools in the connector's list are named for engagements: `ordinal_manage_engagements` and `ordinal_list_engagements`. The connector works within the user's Ordinal workspace.